After a call to `client.messages.create()` in the Anthropic Python SDK, what comes back is a response object with a lot of information: metadata about the request as well as the text Claude generated. Usually only the text is wanted, such as a one-sentence definition of quantum computing. In the first example of Claude Academy's "Building with the Claude API" course, which uses `claude-haiku-4-5` and saves the response in a variable called `message`, the clean output comes from this expression:

```python
message.content[0].text
```